**I've got numpy, scipy and pandas. A colleague said matplotlib is only a nice-to-have for the trial forecast skill. True? And is there anything else like that?**

Your colleague is right. The clinical-trial-forecast skill in Anthropic's anthropics/life-sciences repository has three optional Python packages, listed in its `requirements.txt`, and matplotlib is one of them. Each serves one purpose. You use matplotlib for figures and markdown for the HTML version of the report. The third, pyarrow, is for Parquet input to the script `scripts/add_data.py`. The numpy, scipy and pandas you already have are the ones the model step requires. The skill installs nothing on its own, so any optional package you want is one you add yourself.